Claude Desktop on third-party (3P) needs outbound access to a set of network hosts from every device that runs it, and an organization has to allow those hosts on its perimeter firewall, the corporate network control over what a device can reach. The set isn't the same for everyone. Three things shape it: the inference provider that serves the model, the settings applied to the app, and the features that have been turned on.